**Library marketplace**

The library marketplace is the `manual` plugin marketplace owned by a Claude Enterprise organization, where `manual` means that its Plugins are uploaded. It is the destination for any upload that names no marketplace. It does not exist from the start: it comes into being the first time something is put in it. From that point on, the Claude API's List Plugin Marketplaces endpoint, `GET /v1/organizations/plugin_marketplaces`, includes it in its results, and not before.